Comparing exports, an analyst at a vineyard cooperative notices that a Slack channel's record shows only one line of guidance for Claude, although the workspace has guidance too. She suspects the export script is dropping data.

The script is fine. In the Claude Tag API (beta, Claude Enterprise organizations only), a channel object's `settings` contains just what that channel stores, with nothing inherited:

```json
"settings": {
  "enabled": null,
  "instructions": "Answer in the language of the question.",
  "model": null,
  "environment_id": null,
  "guest_policy": null,
  "reply_mode": null
}
```

Workspace objects carry the same six fields: `enabled`, `instructions`, `model`, `environment_id`, `guest_policy`, and `reply_mode`. The workspace's guidance sits in the workspace's own `settings`.

Beside `settings`, the channel's `sources` field names the level each stored value comes from. Here `sources.instructions` lists an entry of type `slack_channel`.